# Comparison: template, skill or agent in a plugin command

Anthropic's plugin-dev command-development reference shows three bundled resources that can shape what a Claude Code plugin command produces. They differ in purpose, in location and in how the command reaches them.

| | Template | Skill | Agent |
|---|---|---|---|
| Purpose | Standardized output generation | Specialized domain knowledge | Deep code analysis, in the example given |
| Location | A file in the plugin, such as `templates/component-docs.md` | Must be defined in `skills/` | Must be defined in `agents/` |
| How the command uses it | An `@` file reference | Mentions the skill by name | Names the agent in the prompt |
| Example | Component documentation | `api-docs-standards` | `code-analyzer` |

A template is addressed by path. `${CLAUDE_PLUGIN_ROOT}` resolves to the plugin directory's absolute path, and `$1` holds the component name the user supplies:

```markdown
---
description: Generate documentation from template
argument-hint: [component-name]
---

Template: @${CLAUDE_PLUGIN_ROOT}/templates/component-docs.md

Generate documentation for $1 component following the template structure.
Include:
- Component purpose and usage
- API reference
- Examples
- Testing guidelines
```

Skills and agents are addressed by name instead. For a skill, the reference calls the mention a hint that Claude should invoke it. Its API example asks the `api-docs-standards` skill to ensure that endpoint descriptions, parameter specifications, response formats, error codes and usage examples are covered.

For an agent, the reference says Claude will automatically use the Task tool to launch it. The launched agent can reach the same plugin resources.